Marcus freelances for several clients, and his list of conversations with Claude has turned into a long scroll. He sees no button for arranging it, and he also needs a conversation that he put away last month.

In the current layout of the Code tab in Claude Desktop, the control stays hidden until it's needed. Each conversation there is a session, listed in the sidebar. When Marcus hovers over a heading in the session list, the **Group and sort** icon appears, and he clicks it to arrange his sessions.

The conversation he put away is an archived session, and the same icon leads to it. He selects **View all**, then opens the **Archived** tab. If that tab isn't there, he opens the **Active** menu and selects **Archived**. The earlier layout uses a **Filter** icon instead.